A vendor of an internal knowledge-search tool has customers applying to Anthropic for zero data retention (ZDR). Anthropic gave the vendor a later date for one specific model, and the project manager asks whether the team can delay splitting requests and still use that model with ZDR now.

On Claude Platform, separating traffic means using a ZDR workspace for approved end customers (the vendor's customers) and a 30-day retention workspace for all others. With a later date for a specific model, the vendor separates that model's traffic by that date instead. To use that model with ZDR before the date, the vendor accepts the Platform Zero Data Retention terms.

The later date covers only that model. If the tool also uses other models that the terms cover, the team must separate their traffic before accepting.